`pdf-processing/` is an example directory for a custom Agent Skill on Claude Platform, distinct from the pre-built `pdf` Skill. It contains `SKILL.md` with the main instructions, `FORMS.md` with a guide to filling forms, and `REFERENCE.md` with a detailed API reference. A `scripts/` subfolder holds one utility script, `fill_form.py`.

```
pdf-processing/
  SKILL.md
  FORMS.md
  REFERENCE.md
  scripts/
    fill_form.py
```